**A secret in a required field changes the stdin advice**

Most request bodies held in a shell variable go to the `ant` CLI through a here-string, `<<<"$body"`. A body containing a secret is a poor fit, because a here-string can place it in a temp file. Piping avoids the here-string, and its usual risk (a missed body and a silent, incomplete request) doesn't apply when the secret's field is required: if `ant` misses the body, it halts with nothing sent. The Claude API case is `auth`, required by the beta command `ant beta:vaults:credentials create`, and the form to use is `printf '%s' "$body" | ant ...`.